Two engineers at a logistics company open the same repository in Claude Code. Wen is asked to approve the tool connections the repository defines. Marcus, also at an interactive terminal, never sees the question, and the tools simply load. He asks whether his install is faulty.

The connections are project-scoped MCP servers, defined in the repository's `.mcp.json`, and Claude Code normally asks before using them in an interactive session. It skips that approval prompt when two conditions both hold:

1. The session was started in the `bypassPermissions` permission mode.
2. `skipDangerousModePermissionPrompt` is set in the person's user settings or in managed settings.

Marcus should check how he launches Claude Code, then look in his user settings and ask his administrator about managed settings. If he wants a particular server kept out, adding it to `disabledMcpjsonServers` blocks it in every permission mode, including `bypassPermissions`.